The owner's nephew maintains the job-quoting system at a commercial print shop, all in Docker Compose. Assuming that containers talk over `localhost`, he put that into one of the addresses in a config file. Now Claude can't reach the quoting tools, and the diagnostic reports that `local proxy` fails.

`local proxy` is one of the checks that the tunnel client's `doctor` command runs in a Claude Enterprise MCP tunnel. On Docker Compose, a failure there calls for two steps.

One is to open `config/tunnel-client.yaml` and confirm that `proxy.url` is exactly `http://mcp-proxy:8080`. His `localhost` edit replaced that value, so he restores it.

The other is to take the error from the proxy's logs and look it up among the proxy errors. That log lookup applies on Helm installs too, whereas the `proxy.url` check is specific to Docker Compose.